**How do I resume in Python after the Claude API pauses for compaction?**

*My first request used `"pause_after_compaction": True`. Is there a special resume call?*

You resume with another Messages API request. Threshold compaction is the beta that summarizes older context, and the pause returns its summary in a `compaction` block. Given the `client`, `messages` and `response` from your first call, check the stop reason, append the content as an assistant turn, and call again:

```python
if response.stop_reason == "compaction":
    messages.append({"role": "assistant", "content": response.content})

    response = client.beta.messages.create(
        betas=["compact-2026-01-12"],
        model="claude-opus-5-6",
        max_tokens=16000,
        messages=messages,
        context_management={"edits": [{"type": "compact_20260112"}]},
    )
```

The follow-up still sends the beta and the `compact_20260112` edit. This check misses pauses where safeguards block the summary, which have the stop reason `refusal`. Looking for the `compaction` block catches those too.